A grant-writing service streams lengthy proposal drafts from Claude Opus 4.5, and a dropped connection sometimes leaves half a draft. The developer wants the second half without starting over.

On Claude 4.5 models and earlier, Messages API stream recovery has three steps: save everything received before the error, send a new request with that partial response as the beginning of an assistant message, and stream the rest. In the Python SDK, with `partial` holding the saved text:

```python
with client.messages.stream(
    model="claude-opus-4-5-20251101",
    max_tokens=1024,
    messages=[
        {"role": "user", "content": "Draft a proposal for a community garden grant."},
        {"role": "assistant", "content": partial},
    ],
) as stream:
    for text in stream.text_stream:
        print(text, end="", flush=True)
```

Claude 4.6 and later differ at step two: a user message carries the partial response and tells the model to continue. Tool use and thinking blocks cannot be partially recovered, and streams with structured outputs or strict tools must be resent rather than continued.